**How an MCP client says it can accept task handles**

Before a Model Context Protocol client can receive a durable task handle in place of an immediate result, it has to tell the server that it understands one. It does so in every request, by placing its capabilities inside `params._meta`:

```json
"_meta": {
  "io.modelcontextprotocol/clientCapabilities": {
    "extensions": {
      "io.modelcontextprotocol/tasks": {}
    }
  }
}
```

The key under `extensions`, `io.modelcontextprotocol/tasks`, names the MCP Tasks extension, and its presence is the client's declaration of support.